# Does it apply to my setup? Provider and telemetry conditions in Claude Code 2.1.334

Four changes in Claude Code 2.1.334 depend on how a session connects or on whether telemetry is on.

**If you use a third-party provider or have telemetry off,** the new auto-compact default was already on for you at release. Auto-compact's per-model auto setting moved to near 400K on most current 1M models, with `-p` and SDK runs included. For other users the change was still rolling out. The size that `/autocompact` sets can be seen and changed in the new Auto-compact window row of `/config`.

**If you are on Bedrock, Agent Platform, Foundry or a gateway, or have experimental betas off,** check whether the text you pass to `--system-prompt` contains this line:

```
__SYSTEM_PROMPT_DYNAMIC_BOUNDARY__
```

When it does, the text above the line gets its own cache breakpoint.

**If you authenticate with an API key, Bedrock or Google Cloud's Agent Platform,** the account email check now runs for you. It also refuses your git email as a client's identity, which it did not do before. Disabling the Privacy plugin stops the check.

**If telemetry is off and you use `/design-sync`,** the command now publishes your design system to Claude in that case too. When a session cannot publish it, `/design-sync` says why.